Players of a board-game companion app ask dozens of questions about one long rulebook, and each answer shows the rule it relies on. The developer wants to reuse work between requests and is unsure what to mark for reuse: the rulebook, or the references that Claude returned earlier.

With the Claude API, the rulebook is the part to mark. Citations, the blocks in a response that point to supporting passages, work with prompt caching, but those generated blocks cannot be cached directly. The source documents behind them can be.

Add `cache_control` to the top-level `document` content block that holds the rulebook, for example `"cache_control": {"type": "ephemeral"}`, and leave citations enabled on that block. Claude still produces cited answers, and later requests that send the same document benefit from the cached content.